A high school science teacher is preparing a new unit on cell biology. Her materials are in Zoho WorkDrive, and she wants an AI assistant to make a folder for the unit, relocate last year's worksheets into it, and give a co-teacher the folder. Her question is whether an assistant can change things there or only look at them.

The Zoho WorkDrive MCP connector in the Claude marketplace can make such changes, with one condition. Its listing states: "With the required permissions, it can create, update, move, and share files and folders."

Her plan uses three of those four actions. The new unit folder is something to create, the worksheets are files to move, and the co-teacher's copy of the access comes from sharing. Revising an existing worksheet would use the fourth action, update. All four depend on the connector having the required permissions.